The Claude Enterprise Admin API supports changing spend limits as well as reading them. An admin of a Claude Enterprise organization can set a per-user override, which is a spend limit override for an individual member, and can clear that override. The same API also lets the admin approve or deny spend limit increase requests.